Consider a single-tenant deployment that you ship for one customer but can't fully supervise. If it has a bug or exposes its credential, you want the billing damage limited to that one customer. Claude Platform provides this limit through a credential that arrives with each customer you link: the customer's OAuth access token in Linked billing, which can't bill anyone else. An agent's sandbox is another typical place for it. Plan for change, since Claude Platform OAuth is a Beta Service that may alter endpoints, parameters and behavior and might not fit production use.